Could an even cheaper Claude tier have passed? The team behind one measured ordinary-workload migration never checked. Replaying their eval under step-down-on-pass rules reaches the same winner after two probes of tier and effort level, then spends a third probe one tier lower to answer that question. Their run on the frontier tier is not wasted in the replay: it measures the quality ceiling, serving as the declared quality probe of the model × effort walk.